**`err.StatusCode` undefined**

*Go, Claude API. The compiler rejects `err.StatusCode` after `client.Messages.New`. How do I get the HTTP code?*

`StatusCode` belongs to `*anthropic.Error`, so you have to unwrap `err` into that type first. It takes three steps: declare a variable of type `*anthropic.Error`, give `errors.As` its address, and read the field only when the call returns true.

```go
var apierr *anthropic.Error
if errors.As(err, &apierr) {
    switch apierr.StatusCode {
    case 429:
        // back off and retry
    }
}
```

Note the `&` in `&apierr`. A true result means the Claude API answered with a non-2xx response. A false result means the failure happened at the transport level, and there is no API status to read.